A woodworker who also writes code had a cut-list calculator that ran entirely inside a browser tab. In late August 2024 he wanted to add a button that asked Claude to explain the cutting order, and he hoped to make that call from the page itself.

Browser usage of the SDK fit this design. Anthropic added support for it on August 22, 2024 by returning CORS (cross-origin resource sharing) headers in the Claude API's responses. The feature had to be enabled explicitly, with one setting supplied at SDK instantiation, the point where the code creates the SDK client:

```
dangerouslyAllowBrowser: true
```

Two pieces worked together: the CORS headers came from the Claude API, and the developer's part was setting `dangerouslyAllowBrowser: true` when instantiating the SDK in the calculator page.